Volunteers at a community orchestra want to ask Claude about the season's programme notes. Their Rust prototype sends the PDF off successfully, throws away the return value, and then tries to mention the document in a prompt by typing its file name.

The discarded value is the missing link. In the Anthropic Rust SDK, the Files API call `client.files().upload(upload).await?` accepts an `Upload` (a value describing the file to send) and returns a file object. That object's `id` field is what a message content block uses to point at the uploaded file.

```rust
let upload = Upload::from_path("programme.pdf").await?.content_type("application/pdf");
let file = client.files().upload(upload).await?;

let block = DocumentBlockParam::from_file_id(&file.id);
```

`DocumentBlockParam` is the content block for a document such as a PDF, and `from_file_id` builds it from `file.id`. The block then goes into a user message. The upload needs no beta header.